**Q: I've heard the Clio plugin for Claude can show how a particular judge handled similar matters before. True?**

Yes. That is part of the Clio plugin's docket analysis, and it extends to opposing counsel as well: users can see how either a judge or opposing counsel has handled similar matters. Docket analysis has two other uses. Users can review filings in US federal and state cases, and they can build procedural timelines. The plugin gives Claude access to Clio Docket along with Clio Library, with citations back to the underlying sources. Clio Work is required, and available features and jurisdictions depend on the user's plan.